On a dispatch dashboard for a courier service, some agent jobs show as active the instant they are created and others sit untouched. The developer finds that the untouched ones are the deliveries where the driver left no notes, so his code passed an empty list of opening messages.

This matches how Claude Managed Agents (beta) treats `initial_events`, the optional array of events sent when a session is created. A non-empty list starts the agent loop in the same create call: the session, an agent instance within an environment, is created directly in the `running` status and needs no further request. An empty list is equivalent to omitting the field.

In Python, `initial_events=[]` therefore only creates the session, and work begins when a user event is sent later. He can either include at least one `user.message` for every delivery or send the user event once notes arrive.